**A chatty one from the ops channel:** So yesterday I nulled out a session's budget so it could finish a migration. Done now, and I'd like the cap back on, same as I do with our deployment. Why the 400?

**Answer:** Sessions and deployments follow different rules in Claude Managed Agents (beta). On a session, the budget can be attached only at creation. Removing it is one-way: re-adding returns a 400 error, just as adding a budget to a session created without one does. Next time, raise `max_list_cost` instead of removing it, and the session keeps a cap.

A deployment, which starts sessions and copies its cap onto each, is the flexible one. You can clear its budget with `"budget": null` and set it again whenever you like.